**What the cease-desist skill reads before it starts**

The `cease-desist` skill belongs to the ip-legal plugin in Anthropic's claude-for-legal GitHub repository. It drafts or triages a cease-and-desist letter (C&D), which asserts a legal right and demands that someone stop doing something. Its work begins with the practice profile, stored at:

```
~/.claude/plugins/config/claude-for-legal/ip-legal/CLAUDE.md
```

Four parts of that file are loaded. `## Enforcement posture` supplies the posture, the C&D triggers, the soft-letter criteria, the approval matrix and the automatic escalations. `## IP practice profile` gives the practice area mix, the registered jurisdictions and the outside counsel roster. `## Outputs` covers the work-product header and role, and `## Who's using this` says whether the user is a lawyer or a non-lawyer. If the profile's seed documents point to a C&D template or an enforcement playbook, Claude is told to read it and match its structure.

A second layer of context depends on `## Matter workspaces`. When `Enabled` is `✗`, the default for in-house users, the matter machinery is skipped and practice-level context applies. When workspaces are enabled but no matter is active, Claude asks: "Which matter is this for? Run `/ip-legal:matter-workspace switch <slug>` or say `practice-level`."

With workspaces enabled and a matter active, Claude loads that matter's `matter.md` for overrides specific to it, such as a different posture or a different approver. Outputs go to the matter's own folder:

```
~/.claude/plugins/config/claude-for-legal/ip-legal/matters/<matter-slug>/
```

The files of other matters stay off limits. The skill instructs Claude never to read them unless `Cross-matter context` is `on`.